When a Claude Platform feature stores data for its own use, that data sits outside one Zero Data Retention beta. A Claude Managed Agents session is an example, and so are the results of a Batch API job, a file uploaded through the Files API, and a code execution container. The exclusion applies even if the feature is used inside a Messages API request. What Enterprise Frontier Safeguards (EFS) does cover is Messages API requests to any model in an EFS-configured workspace.